**A URI prefix does not make a resource a skill**

Deciding that a resource is a skill from its URI scheme alone is forbidden for hosts that work with the Model Context Protocol (MCP) Skills extension: they MUST NOT do it. Servers have latitude here, because choosing a different scheme for their skills is permitted (MAY). The extension still names a preferred one that servers SHOULD adopt, seen in URIs like `skill://code-review/references/checklist.md`, and that scheme is `skill://`.